**Resource-named ID fields in the Anthropic C# SDK**

Resource-named ID fields, such as `skill_id`, `message_batch_id` and `telemetry_destination_id`, carry the name of the resource they identify. Anthropic C# SDK 13.21.0 (2026-12-14) added them to Claude API delete responses and deprecated the generic `id` in those responses. Webhook event data got the same treatment in that release: named IDs such as `session_id` were added and `data.id` was deprecated. Version 13.23.0 (2026-12-18) applied the delete-response change to Claude Tag delete responses, and 13.24.0 (2026-12-21) applied it to more delete responses.